# Briefing: sandbox and reliability safeguards in Claude Code 2.1.77 to 2.1.79

**Security fix, 2.1.78.** Before this release, Claude Code silently disabled its sandbox when a user had set `sandbox.enabled: true` but dependencies were missing. Version 2.1.78 fixed the silent disable by showing a visible warning at startup in that situation. A later release, 2.1.83, added `sandbox.failIfUnavailable`, which exits with an error when the sandbox is enabled but cannot start.

**Finer read rules, 2.1.77.** The sandbox filesystem settings gained `allowRead`. It restores read access inside regions covered by `denyRead`, so part of a denied area can be opened again.

**Disk protection, 2.1.77.** A background bash task is killed once its output exceeds 5GB. The purpose is to keep a runaway process from filling the disk.

**Hung sessions, 2.1.79.** The non-streaming API fallback received a timeout of 2 minutes per attempt, which prevents sessions from hanging indefinitely. Version 2.1.83 later raised the fallback timeout from 120s to 300s for local use.

**Reacting to API errors, 2.1.78.** The `StopFailure` hook event fires when an API error ends a turn, for instance a rate limit or a failed authentication.

**Plugin seeding, 2.1.79.** `CLAUDE_CODE_PLUGIN_SEED_DIR` can hold more than one seed directory. The separator is the platform's path delimiter, so a Unix value uses `:` between directories and a Windows value uses `;`.